For translational work, frugal science and global health, the relevant questions are practical: What problem does this solve? How many people have this problem? How much better is their life if you solve it? What's the cost per person helped? A medical device can be counted by patients who can access treatment, a neglected tropical disease intervention by quality-adjusted life years per $100, and the Foldscope paper microscope by its accessibility to millions of students globally. The bio-research plugin's Optimization Function Selection skill (anthropics/knowledge-work-plugins) groups these under its Typical Invention/Application framework.